An app review, when triggered by a change to your OAuth app, cancels any open connector review request. This applies to sign-up from your connector, the beta feature in which Claude displays a dialog box with **Continue with Claude** when someone adds your connector. The app here is the OAuth app, managed in the Claude Console, that your live server uses. The cancellation happens when the change starts a review of that app.